**Access requirements for List User Activity**

`GET /v1/organizations/analytics/users`, the List User Activity endpoint of the Claude API's beta organization analytics API, reports activity metrics for each user in an organization. Two conditions govern access. The first concerns the organization, which must be on a Claude Enterprise plan. The second concerns the credential: the request must use an API key that has the `read:analytics` scope.